If a Claude Code hook keeps running every time despite having a `matcher`, check whether its event supports one. On some events the field is ignored silently, and the hook always fires. Ten events behave like this: `CwdChanged`, `MessageDisplay`, `WorktreeRemove`, `WorktreeCreate`, `TaskCompleted`, `TaskCreated`, `TeammateIdle`, `Stop`, `PostToolBatch`, and `UserPromptSubmit`. For these events the `matcher` field can simply be left out.